Graduate student Elias clears out his session list in Claude Code on the web at the end of each week. One cloud session looks idle, but it still has a job running in the background. He is counting on a confirmation prompt to warn him before he archives anything important.

He shouldn't count on it. In Claude Code 2.1.340, Claude Code on the web changed archiving an idle cloud session to usually skip the confirmation when background tasks are running. The changelog adds a warning: archiving can stop those tasks.

So an idle session with running background tasks will usually be archived without a prompt, and the tasks can end as a result. Elias checks for background tasks himself and waits for his job to finish before he archives that session.